**Q: Why can't my team switch to Auto mode in Claude Code? We're on Claude for Government and haven't touched any settings.**

That is the default state. The **Auto mode** setting controls whether members can switch to Auto mode in Claude Code and Claude Desktop, and it starts as **Blocked**. A tenant administrator or organization owner can change it under **Integrations** on the admin portal's **Config** page. One condition matters: the setting takes effect only once your agency has the **Claude Code** section on that page. While Claude Code is in early access, that section appears after your agency has been given access.